A grant-writing tool for nonprofits uses one agent to gather figures from a spreadsheet service and another to draft the narrative. The developer plans to hand each agent its own copy of the user's login.

No copies are needed in a Claude Managed Agents (beta) multiagent session. The developer passes the user's vault, the collection of credentials stored for that person, in `vault_ids` once at session creation, and its credentials apply to every thread.

One condition decides which agent uses them: an agent authenticates with the vault credentials when its own definition declares the matching MCP server. An MCP credential is keyed by `mcp_server_url`, so the figure-gathering agent must declare the spreadsheet server at that URL. If the drafting agent later needs the same service, the developer declares that server in the drafting agent's definition too, and the same stored credential serves it.